**reg-feed-watcher works without paid feeds**

`reg-feed-watcher`, the skill that checks regulatory feeds in the regulatory-legal plugin of Anthropic's claude-for-legal repository, does not require TR or CourtListener. The skill describes the arrangement this way: "Free feeds are the baseline; paid feeds add depth." Its free tier, which is always active, includes the Federal Register API and direct regulator RSS feeds.